**Q: A route has an IAM permission defined and my role includes it. That guarantees my organization can call the route, right?**

No, the permission settles authorization only. For Claude Models on Google Cloud (Anthropic managed), 74 permissions are listed across 118 routes, and some of those routes might not be available to your organization. Check feature support to learn which features you can use.

The permissions are written in the short form `resource.verb`, such as `messages.create`, and the ones ending in `get` or `list` are read-only. Routes outnumber permissions because one permission can authorize several routes, while each route needs just one permission. `files.get`, for example, covers both `GET /v1/files/{file_id}` and `GET /v1/files/{file_id}/content`.